Scheduled tasks come with four limits in the Compliance API, whose session endpoints serve only Claude Enterprise organizations. First, the remote session list, which enumerates cloud sessions, leaves out most runs of Claude Code cloud scheduled tasks, though it can return a run belonging to a project in the new projects experience. Second, no endpoint lists, retrieves, or deletes tasks. Third, the Activity Feed logs nothing when a user creates, edits, or deletes a task. Fourth, deleting a task deletes the sessions that its runs started, and the Compliance API cannot bring them back.